**Okay, my tunnel is up and I have a trycloudflare.com address for my MCP App. I've clicked around Claude for a while and can't work out where it goes. Help?**

You add it as a custom connector, which is how Claude connects to your own remote MCP server. First check that the URL ends in `/mcp`, as in `https://random-name.trycloudflare.com/mcp`. The tunnel's generated address doesn't include that path, so you append it yourself. Then, in Claude:

1. Click your profile.
2. Go to **Settings**.
3. Open **Connectors**.
4. Choose **Add custom connector** and supply the URL.

Claude on the web and Claude Desktop both support MCP Apps. Custom connectors are available on every Claude plan, and the Free plan allows one of them.